**Q: I read that a self-hosted worker downloads memory stores to `/mnt/memory/` and syncs them. Can I count on that on Claude Platform on AWS?**

You can't. That behavior describes self-hosted sandboxes in Claude Managed Agents (beta) generally, but two platforms are exceptions: Claude Platform on AWS and Claude Models on Google Cloud (Anthropic managed). On both, memory stores are usable only by sessions that run in a cloud environment, where Anthropic runs the sandbox. A session in a self-hosted sandbox can't use them there. As a result, if you switch an agent from a cloud environment to a self-hosted sandbox on either platform, its memory stores don't come along. Sessions that need a memory store on these platforms have to stay in a cloud environment.